Three services appear in the Docker Compose file of the Claude Platform MCP tunnels quickstart (research preview). One of them is the sample MCP server, which Claude calls at `https://echo.<your-tunnel-domain>/mcp` after all the services are running. The placeholder stands for the tunnel's domain from the Claude Console. The remaining two services are the proxy (`mcp-proxy`) and `cloudflared`, and together those two containers are called the tunnel stack.